Citations and Claude prompt caching work together through the source documents. Citation blocks are sub-content blocks and cannot be cached directly, but the top-level document content blocks that they draw on can be. The citations setting also affects cache validity. Enabling or disabling citations modifies the system prompt, and because the cache is ordered `tools`, `system`, `messages`, the toggle invalidates the system cache and the messages cache. The tools cache remains valid.